**Chrome gets me nowhere when I type in our tunnel address, `abc123.tunnel.anthropic.com`. Did my Claude Enterprise MCP tunnel deployment fail?**

That attempt can't tell you either way. Only Claude can send requests to a tunnel domain, which makes a browser visit an invalid test, and the same goes for `curl`. An MCP tunnel carries Claude's requests to a private Model Context Protocol (MCP) server in your network, so the check has to start from Claude. Have an Owner add the server under **Organization settings > Connectors** in claude.ai. With a route named `docs` and the server path `/mcp`, the connector URL is `https://docs.abc123.tunnel.anthropic.com/mcp`. Then use the connector from Claude and test a tool call.